`iat` and `exp` are the issued-at and expiry times in the Zoom Video SDK JWT that the Zoom plugin's Next.js examples generate. The Zoom plugin is a partner-built Claude plugin in Anthropic's knowledge-work-plugins repository. `iat` is the current Unix time in seconds minus 30, and `exp` adds `60 * 60 * 2` seconds to `iat`, which makes the token valid for 2 hours. The App Router and Pages Router examples use the same formulas.

```typescript
const iat = Math.floor(Date.now() / 1000) - 30;
const exp = iat + 60 * 60 * 2; // 2 hours
```